Kenji connected his team's agent session to two outside services. He then sent an update naming a third service and found that only the third one remained.

That is the expected behavior of `agent.mcp_servers` in Update Session, the beta Managed Agents endpoint of the Claude API (`POST /v1/sessions/{session_id}`). The field lists the session's MCP (Model Context Protocol) servers as an array of `BetaManagedAgentsURLMCPServerParams`, and it is a full replacement: the array he sends becomes the new list. To end up with three servers, Kenji must send all three. Omitting the field preserves the current list, and an empty array clears it:

```json
{
  "agent": {
    "mcp_servers": []
  }
}
```

The update is valid only for sessions created from an agent or deployment reference, and the session must not be running.